Claude Sonnet 5.6, Sonnet 5.5, Sonnet 5 and Sonnet 4.6 make up the Sonnet lineup for thinking titles on Amazon Bedrock's `bedrock-runtime` endpoint, all in beta through the Messages API. A thinking title is a streamed status line describing Claude's current work during reasoning. Among the four, only Claude Sonnet 4.6 might respond to the `thinking-display-titles-2026-12-01` header with a 400 error, because it falls under the endpoint's caveat for Claude 4.6 and earlier models.